Tomás maintains an MCP server for a ticketing system, and he added a heuristic that decodes any header value that merely looks encoded. Now a reference code of `SGVsbG8=` gets mangled into another word and fails the comparison with the request body.

The Streamable HTTP transport of the Model Context Protocol makes guessing unnecessary. Under SEP-2243 (created 2026-02-04, Final), encoded header values sit between the prefix `=?base64?` and the suffix `?=`. A value missing the prefix, such as `SGVsbG8=`, is treated by the server as a literal value and is not decoded. The same holds when the suffix is missing, as in `=?base64?SGVsbG8=`. Tomás should drop the heuristic and leave both kinds of value exactly as received. The SEP records the design as accepted, so the current MCP specification is where he verifies today's requirements.